**Why expiring credentials suit remote hosts**

Root on an SSH host, or the user's own account there, can obtain the credential that Claude Code uses on that host. Closing Claude Desktop doesn't end the exposure: a credential that Claude Desktop passed stays in use until the Claude Code process stops, and credentials kept on the host after an AWS or Google sign-in there are likewise used while the app is closed and are available to the same accounts. Single sign-on or a credential helper issuing short-lived tokens is therefore a better choice than a long-lived key for SSH remote sessions in Claude Desktop on third-party (3P), 1.40609.0 or later.